**How to delete a Plugin with curl**

These steps use the Delete Plugin endpoint of the Claude Plugins API, which permanently removes a Plugin and all of its versions. The Plugins API is open to Claude Enterprise organizations only, which excludes Claude Platform (Claude Console) organizations and organizations with HIPAA readiness enabled.

1. **Get the right credential.** The endpoint accepts an Admin API key that carries the `write:plugins` scope. Store it in the environment variable `ANTHROPIC_API_KEY`.

2. **Identify the Plugin.** The only path parameter is `plugin_id`, a string holding the Plugin's ID, which starts with `plugin_`. Put that value in `PLUGIN_ID`.

3. **Choose the headers.** You may send `anthropic-beta: ce-plugins-2026-09-01`, which the endpoint accepts but does not require. A request that omits the beta header has to include `anthropic-version`. The command below takes the second route.

4. **Send the request.**

```bash
curl https://api.anthropic.com/v1/organizations/plugins/$PLUGIN_ID \
    -X DELETE \
    -H 'anthropic-version: 2026-10-21' \
    -H "Authorization: Bearer $ANTHROPIC_API_KEY"
```

5. **Check the reply.** Success is HTTP 200 with a `DeletedPlugin` object in the body:

```json
{
  "id": "plugin_01JyHfbRkZvD1gW7oTqXc3Ne",
  "plugin_id": "plugin_01JyHfbRkZvD1gW7oTqXc3Ne",
  "type": "plugin_deleted"
}
```

The `type` field is always `plugin_deleted`, and `plugin_id` gives the ID of the Plugin that was removed, so you can compare it with the value you placed in `PLUGIN_ID`. The third field, `id`, is deprecated and repeats the same value.